# Tracing exercise: which credential does `ant` pick?

The Anthropic CLI (`ant`) walks a list of credential sources and uses the earliest match. A profile here means stored settings and tokens on disk.

1. `ANTHROPIC_API_KEY` or `--api-key-stdin`
2. `ANTHROPIC_AUTH_TOKEN` or `--auth-token-stdin`
3. Profile named by `--profile` or `ANTHROPIC_PROFILE`
4. Workload Identity Federation environment variables
5. Claude Models on Google Cloud (Anthropic managed) settings
6. Claude Platform on AWS settings
7. Microsoft Foundry settings (`ant` 2.6.0 or later)
8. Amazon Bedrock settings (`ant` 2.15.0 or later)
9. Active or default profile on disk

One exception applies from `ant` 2.17.0: the `--profile` flag, unlike `ANTHROPIC_PROFILE`, takes priority over the environment variables in steps 1 and 2.

**Trace A.** `ANTHROPIC_AUTH_TOKEN` and `ANTHROPIC_PROFILE` are both set. The token wins at step 2.

**Trace B.** Google Cloud settings and Claude Platform on AWS settings are both present. Google Cloud matches first.

**Trace C.** Federation variables are set and an active profile exists. `ant` uses federation. A current Anthropic SDK does the same, since it follows this order without steps 5 to 8. A program on the Python SDK before 2.0, the TypeScript SDK before 1.0 or the PHP SDK before 1.0 tries the active profile first, and TypeScript before 1.0 also tries a `default` profile before federation.

**Trace D.** `ANTHROPIC_BASE_URL` is set. It supplies no credential; like the `--base-url` flag, it overrides the host. On `ant` 2.17.0 or later, a request carrying `--profile <name>` disregards the variable.